Piled-up caution refers to cautious instructions carried forward from past sessions in an agent's memory, notes, and instruction files. Claude Fable 5.2 follows such instructions closely, which can lead it to request approvals that aren't needed. In early testing Anthropic saw this mostly where several agents worked together. Clearing outdated instructions out of the agent's context addresses it. A developer-side confirmation step for risky or irreversible actions should stay in place.